Extended thinking gives Claude a fixed token budget for the reasoning it does before answering. In the Claude API this mode is deprecated, and it belongs to earlier models. It differs from adaptive thinking, set with `thinking: {"type": "adaptive"}`, where the amount of thinking adjusts to the request: little or none for a one-fact question, and a lot for a tricky bug.